A digital signage company prints Claude-written weather quips on bus shelter screens. Its parser assumes that text follows immediately after a block opens, and now and then it fails on a tiny event with no text in it.

That event is a `ping`. Claude Messages API streams can include any number of them, at no fixed position. One can land between the start of a block and its first piece of text:

```sse
event: content_block_start
data: {"type": "content_block_start", "index": 0, "content_block": {"type": "text", "text": ""}}

event: ping
data: {"type": "ping"}

event: content_block_delta
data: {"type": "content_block_delta", "index": 0, "delta": {"type": "text_delta", "text": "Hello"}}
```

The fix is to dispatch on each event's type and move past `ping`, without counting events or predicting what comes next. Anthropic recommends its client SDKs for streaming; handling these events is the job of a direct integration.